**Q: I'm new to agents and nervous about giving one more permissions. Has Anthropic said how to decide when it's ready?**

Anthropic addressed this in its October 14, 2026 announcement of OpenTelemetry traces on the Claude Platform. Its position was that "Trusting an agent with more access starts with tracing its model calls, tool use, and MCP server calls." The advice that followed has two steps in order: review the agent's traces, then widen its access as it proves reliable. The traces in question are OpenTelemetry traces from Claude Managed Agents, the Messages API, and Anthropic SDKs, which let you follow each step the agent takes.